To find out which setting made the server refuse a Claude Desktop configuration, read the body of the failed response. The Admin API endpoint `https://api.anthropic.com/v1/organizations/desktop_config` answers a refused document with `400`, and its message points to the offending field along with the rule it violated. A message reading `config.inference.baseUrl: must not embed credentials in the URL` tells you to fix the `baseUrl` value under `config.inference`. The refused document was not stored.